The usage and cost reports provide historical Claude API spend at no charge, which makes them a free input to a cost-per-task baseline. Their contribution stops at the dollars. They do not say how many tasks were completed for that money, so the per-task denominator has to be supplied by the developer or counted from the application's own logs.